# How to set up Claude Enterprise groups with your identity team

A group in Claude Enterprise is a named set of members, used to configure capabilities for many people at once. Setup spans two places: groups and their role assignments live in Organization settings, and membership syncs from the identity provider (IdP).

1. **Confirm where groups come from.** With SCIM sync, Claude reads the IdP's groups automatically. Without sync, create the groups by hand in Organization settings.

2. **Sketch the groups.** List each group and what its role grants, then name the members or functions that must be tightly bounded and the dedicated group that bounds them.

3. **Assign roles in Organization settings.** A role is the permission set attached to a group, and a custom role is one the organization defines itself.

4. **Put members on the Custom role.** Do this by hand or through the IdP role mapping. A custom role's settings apply only to members set to Custom. Anyone left on a built-in role keeps all the surfaces, models and connectors enabled organization-wide.

5. **Brief the identity team.** Bring them the group pattern you chose, the rule that turns IdP groups into Claude groups (with any exception), any group whose role differs from your standard custom role, and the IdP group that maps to the Custom role.

6. **Check the mapping before it goes live.** The mapping is the rule that membership in an IdP group grants a role in Claude. Editing a live mapping changes access for every member it covers, and reversing the edit is a second mass change rather than a simple undo. Adding a group, renaming one or changing its attached role is low stakes by comparison.